"From Claude Code to an AI-native SDLC" is an on-demand webinar from Anthropic; SDLC stands for software development lifecycle. In it, Anthropic's Applied AI team shares the path it follows with enterprise engineering organizations. That path begins with first use of Claude Code and ends with an AI-native process running in the organization's own environment, under its own controls. The featured speakers are Louis Claxton, Forward Deployed Engineer at Anthropic, and Reshmi Krishna, Applied AI Leader at Anthropic.